Tomás runs two taco counters, sells a monthly hot sauce subscription online and takes some catering payments through a third service. He wants tips per counter, subscription income and a look at disputed payments.

The report-builder skill in Anthropic's small-business plugin lists what each payment processor is good for:

| Source | What it's good for |
|---|---|
| PayPal | Settlements, fees, disputes, transaction detail |
| Stripe | Settlements, fees, refunds, subscription revenue |
| Square | In-person sales, per-location splits, tips |

By that list, tips and the split between his two counters come from Square, subscription revenue comes from Stripe, and disputes come from PayPal. PayPal and Stripe both supply settlements and fees. The skill also flags a double-count risk when one sale shows up in two systems, and tells Claude to pick one system as the revenue source per report.